**Q: A nightly job pipes a generator into `ant`. Some nights it dies with `Required flag`, though nobody touched the script. What should I suspect?**

Suspect that the body never reached the command. Anthropic's `ant` CLI for the Claude API looks at stdin once, for at most 10 ms, and ignores it if the generator hasn't produced anything yet. A required field that lived in the body is then missing, and the usual result is that `Required flag` error.

A green run needs checking too. When no required field is missing, for example because flags supply them all, `ant` sends the request without the body and prints no warning. Success therefore doesn't show that the body arrived.

Capture the output before `ant` starts:

```sh
body=$(python3 gen.py) && ant beta:agents create <<<"$body"
```